**Q: Our Slack channels get recreated and reshared all the time, and I can't keep up with the list of agent subjects on our Claude Tag gateway. Is there a lower-maintenance option?**

Yes. When keeping a pinned list current isn't practical, accept every subject that starts with your **Subject prefix**:

```
wimse://identity.anthropic.com/org/<your organization ID>/agent/
```

Include the `/agent/` part in the match. This is the minimum form of the subject check in Claude Tag federated agent access. It doesn't depend on individual agent IDs, which can change when a channel is deleted and recreated or its Enterprise Grid sharing changes. In the sample gateway, you set it up with an `organization_principals` entry in `config.yaml`.